On Claude model versions, the `claude-api` skill offers both reference data and a guided procedure. This open-source Agent Skill holds current model information for the Messages API: model IDs, context window sizes, and pricing. Its `migrate` subcommand gives step-by-step guidance for moving to a newer Claude model, and that guidance includes breaking changes and behavior shifts.

```text
/claude-api migrate
```